**Q: How do I put a password on a PDF and set its printing and editing permissions, then confirm the encryption took?**

The pdf skill's REFERENCE.md in Anthropic's anthropics/skills repository uses the qpdf command-line tool for this. Its command for adding password protection with specific permissions passes `--encrypt` the values `user_pass`, `owner_pass` and `256`, followed by the permission options `--print=none` and `--modify=none`. A `--` separates those settings from the input and output file names. To check the encryption status of the result, it runs `--show-encryption` on the encrypted file.

```bash
qpdf --encrypt user_pass owner_pass 256 --print=none --modify=none -- input.pdf encrypted.pdf

qpdf --show-encryption encrypted.pdf
```